**Renewing stored Zoom OAuth tokens**

New tokens come from a POST to `https://zoom.us/oauth/token` with `grant_type: 'refresh_token'` and the refresh token held in the session, authenticated by a Basic header of the base64-encoded `ZOOM_APP_CLIENT_ID:ZOOM_APP_CLIENT_SECRET`. All three stored values are overwritten, including the refresh token itself:

```javascript
req.session.tokens = {
  access_token: response.data.access_token,
  refresh_token: response.data.refresh_token,
  expires_at: Date.now() + (response.data.expires_in * 1000)
};
```

In the Zoom plugin's In-Client OAuth example, part of Anthropic's `knowledge-work-plugins` repository, the function that does this is `refreshTokens`.